**Project tags explained as a spreadsheet**

A spreadsheet is a useful mental model for project tags, the Claude Enterprise beta feature for tracking spend by cost center or any other category. Projects in claude.ai are tagged through the Admin API, and reports then group the organization's usage and cost by tag.

| Project | `cost_code` | `team` |
|---|---|---|
| Market analysis | `CC-4410` | `research` |
| Contract review | `CC-4410` | `legal` |
| Hiring plans | `CC-2075` | `people` |

**Column headings are tag keys.** A tag key is the category being reported on, such as `cost_code`. The claude.ai interface calls it simply a tag.

**Cells are values.** A value is the code itself, such as `CC-4410`. A heading and a cell together make one project tag.

**A row spans many columns, but each cell holds one entry.** Contract review has both a `cost_code` and a `team`. It can't have two values for `cost_code`, because a project takes one value for each tag key.

**A report groups rows by one column.** Grouped by `cost_code`, Market analysis and Contract review are added into a single `CC-4410` total. Hiring plans produces a second total, under `CC-2075`.

**Where the comparison stops working.** Editing a spreadsheet cell moves the whole row into another group. Project tags take time into account: usage counts toward the value that the project had when that usage occurred. If Hiring plans later changed to `CC-4410`, the usage from its time under `CC-2075` would count toward `CC-2075`.